**1080p versus smaller images in Claude Sonnet 5 computer use**

1080p came out of Anthropic's internal computer use testing as an image resolution with a good balance of performance and cost for Claude Sonnet 5. Computer use is the capability by which the model operates a user interface. Two smaller options sit below 1080p: 720p and 1366×768. Both cost less and still perform strongly, which makes them the candidates for workloads that are particularly sensitive to cost.